**Session tags: who sets them and where the Compliance API returns them**

Session tags are values, such as a cost code, that a user attaches to a remote (cloud) session. The user must own the session, the session can't be in a project, and the Claude Enterprise organization must be eligible for tags. In the Claude Compliance API, both `GET /v1/compliance/apps/sessions/remote` and `GET /v1/compliance/apps/sessions/remote/{session_id}/messages` report them in a `tags` object, formatted the same way as the `tags` object on a chat.

```json
"tags": {
  "cost_code": "CC-4410"
}
```